**Handing off a slow render without breaking the call**

Priya maintains a video-rendering tool that Claude Code reaches over the Model Context Protocol (MCP). Renders are slow, so her server now replies to every call with a job ticket. Some calls fail with `Unsupported result type 'task' for tools/call`.

The MCP tasks extension is the right mechanism for a long-running `tools/call`, but a server may answer with a task only when the request carries the extension. On a protocol revision 2026-07-28 connection, her server should check `params._meta["io.modelcontextprotocol/clientCapabilities"]` for this entry:

```json
{ "extensions": { "io.modelcontextprotocol/tasks": {} } }
```

A call that can't become a task omits the entry, and a task answer to it produces that tool error. The same error appears when the task answer has no `taskId` or no valid `status`, so Priya should check both fields too.